Effort, set on the agent's model, is the control to reach for in Claude Managed Agents, where a developer cannot choose a token budget for thinking. For Claude 4.5 models the service applies its own unchangeable budget, while newer models run adaptive thinking. Picking a budget yourself is possible only through the Messages API, using the `budget_tokens` field of the deprecated extended thinking mode.